**Q: We copy a local config file onto each machine with a script and leave `coworkEgressAllowedHosts` out, which blocks network access for shell commands in Claude Desktop's Code tab. Can I keep relying on that?**

Not from Claude Desktop v4.16336.0 (2026-11-03) onward. That release changed what an unset `coworkEgressAllowedHosts` does on a device whose only configuration is a local file, and a file copied by a script counts. On such a device, omitting the key stopped keeping the Code tab's shell commands off the network. The exception is a device where `blockReadsOutsideWorkingDirectories` is on.

An empty list is different from an unset key. It still allows no host, for shell commands where Claude Code's sandbox runs. The change left Cowork and Chat as they were.